**Code review checklist for memory tool path handling?**

For a handler of Claude's memory tool, look for five defenses against directory traversal (paths that escape the memory folder):

1. Every path begins with `/memories`.
2. Paths are resolved to canonical form and confirmed to be inside the memory directory.
3. Patterns such as `../` and `..\\` are rejected.
4. URL-encoded traversal (`%2e%2e%2f`) is caught.
5. The language's built-in path security utilities are used, such as `pathlib.Path.resolve()` and `relative_to()` in Python.

A Python sketch:

```python
from pathlib import Path

ROOT = Path("/srv/agent-memory").resolve()

def safe_path(path: str) -> Path:
    if path != "/memories" and not path.startswith("/memories/"):
        raise ValueError(path)
    if any(s in path.lower() for s in ("../", "..\\", "%2e%2e%2f")):
        raise ValueError(path)
    target = (ROOT / path[len("/memories"):].lstrip("/")).resolve()
    target.relative_to(ROOT)  # raises ValueError if outside ROOT
    return target
```